A Google Cloud Storage bucket that serves as customer-owned storage for Enterprise Frontier Safeguards (in beta) needs prompt repair if it stops working. Restore it within about 46 hours of the request and keep each workspace on it, or you can lose the Sealed Safety Data (encrypted prompts, responses, and model reasoning) that wasn't written. Anthropic stops retrying by about 72 hours after the request and then deletes the data. Nobody can recover it.